Suppose a research app needs only a short line saying what Claude is busy with during its thinking, and has no use for the thinking summary. Since December 21, 2026, the Claude API has offered that in beta on Claude 4 and later models. The app streams the response, sends the beta header `thinking-display-titles-2026-12-01`, and gives `thinking.display` the value `"titles"`. Status lines then come back instead of the summary. The feature's name is thinking titles.

```json
"thinking": { "display": "titles" }
```